A startup founder using Claude has been growing one giant instruction file that covers investor updates, hiring emails, bug triage and brand colors. He intends to upload the whole thing so Claude can handle everything from one place. Custom skills are the right Claude feature for teaching these workflows, and they work on Free, Pro, Max, Ultra, Team and Enterprise plans with code execution enabled. A single catch-all package is the wrong shape, though. Anthropic advises organizing skills by purpose, which means making a separate skill for each purpose instead of one meant to do everything. The founder would split his file into four skills: investor updates, hiring emails, bug triage and brand guidelines. Each gets its own specific description, which tells Claude when to invoke it, and its own on/off switch in Customize > Skills.